**Three ways Claude brings the web into a chat**

Enabling web search in Claude, with a supported model such as Opus 5.5 or Haiku 4.5, opens three routes to live content. They differ in what starts them and in how the reader traces the result.

**A search.** The trigger is a question on a topic that benefits from current information. Claude calls a search tool and grounds its answer in what it finds on the live web. Verification is built in, since every such response includes citations.

**A fetch.** Here the user supplies a specific URL, and Claude retrieves that page directly through a feature named web fetch. People on free Claude accounts should know its cost: asking for a summary or analysis of a long linked article or document loads the whole text into Claude's context window, which can use up a significant portion of the usage limit. A 10,000-word article fills substantially more of that window than a regular search query.

**An image search.** Visual requests lead Claude to pick images from web search results. Typical requests include comparing similar items side by side, finding visual matches for an insect, plant or object, previewing a recipe before cooking, and viewing photos of a product under consideration. The images come through Bing, so the Microsoft Privacy Statement is the relevant privacy document for image search. Each picture includes a source link that leads to the page it came from.